Priya coordinates volunteers for a weekend food drive. After she sends shift reminders, she is never sure which ones arrived, and when someone misses a shift she cannot tell whether the message failed.

According to Bird's listing in the Claude marketplace, Claude connected to the Bird plugin reports the outcome of what it sends: Bird says it returns a delivery timestamp or the exact failure reason instead of a guess. The listing also says which Bird system carries each channel. Email, SMS and WhatsApp go out on Bird's own sending infrastructure and carrier connections. Calls are placed on Bird SIP trunks, the connections Bird uses for voice calls. Live events reach every open browser and app over Bird Realtime.

With Bird connected, Priya could ask Claude to text a reminder and, by Bird's account, learn either when it was delivered or why it failed.